An inventory built by listing Bundles through the Claude Tag API, a beta for Claude Enterprise organizations only, is incomplete and partly read-only. Missing from it are the Bundles that Claude Tag manages for itself, for example a channel's own Bundle, which people edit in claude.ai. Present in it, but with contents that the API won't alter, is the Bundle that claude.ai attaches as part of an on-call setup, known as the on-call Bundle.